`helm uninstall mcp-tunnel -n mcp-tunnel` is only the first of two cleanup commands after a failed setup of an MCP tunnel on Claude Platform (research preview). Setup runs as a pre-install hook Job, and Helm doesn't manage hook resources, so you delete the Job yourself before retrying. Inspect it beforehand with `kubectl logs job/mcp-tunnel-setup -n mcp-tunnel`.

```bash
helm uninstall mcp-tunnel -n mcp-tunnel
kubectl -n mcp-tunnel delete job mcp-tunnel-setup
```